**Loopback means local only. So nobody else in the office can hit my self-hosted Claude Managed Agents Compose server, correct?**

That depends on your Docker version. By default, the Docker Compose stack for self-hosted Claude Managed Agents publishes port 8400 only on the Docker host's loopback address, `127.0.0.1`. Under some Docker Engine releases before 28.3.3, however, machines on the host's local network can reach that port as well. The server speaks plain HTTP, so traffic to it isn't encrypted.

Network exposure isn't the only concern. Agent tools run in containers on that same host, so pick a machine that holds nothing you need to protect. The Compose stack is for development and not for production.